`toolset_name` on a `tool_use` block identifies the toolset that Claude's call belongs to. In a manual loop over the browser toolset (beta in the Claude Python and TypeScript SDKs), compare it with the name held by your toolset instance, `browser`, to select that toolset's calls from `response.content`. The instance exposes the name as `browser.toolset_name` in Python and as `browser.toolsetName` in TypeScript.

```python
calls = [
    block
    for block in response.content
    if block.type == "tool_use" and block.toolset_name == browser.toolset_name
]
```